**Keeping the hosted merchant agent in sync with its code (anthropics/commerce-agents)**

Two files that define the merchant agent on Managed Agents hold content that originates elsewhere in the anthropics/commerce-agents repository. The custom tools in `agent.yaml`, the agent's manifest, come from `merchant_agent.tools.registry`, while `system.md`, its system prompt, comes from `merchant_agent.prompt`. The tool lists in the managed-agents README are a third thing with a source to match. Comparing all three with their sources is the job of one script, `scripts/check.py`.